# Using Claude Code agent view with vim editor mode

Claude Code's vim editor mode gives the prompt an INSERT mode and a NORMAL mode. Agent view is the research-preview screen that lists background sessions. These steps move between the two with vim editor mode on, and each step names the release that introduced its behavior.

**1. Clear the prompt and press `←`.** You can do this from either mode. Version 2.1.219 extended the gesture to NORMAL mode and put the footer's `←` hint there too. In earlier versions both the gesture and the hint were limited to INSERT mode, and `←` on an empty prompt in NORMAL mode did nothing.

**2. Expect a confirmation if you just pressed `u`.** Version 2.1.221 made `←` ask for confirmation when it directly followed an undo that left the prompt empty. It is the same confirmation that follows deleting your text or moving through prompt history, and only the second press switches. On older versions, the first press after `u` went straight through.

**3. Type a task in agent view's input, and press `Esc` to edit it with vim commands.** Version 2.1.239 changed `Esc` in that input to go from INSERT to NORMAL mode while keeping what you typed, which matches the main prompt. Before v2.1.239, the same key cleared the input.

If `Esc` clears your agent view input while vim editor mode is on, that matches the behavior before v2.1.239. An unresponsive `←` in NORMAL mode on an empty prompt matches the behavior before v2.1.219.